The owner of an online plant nursery wants Claude to write thousands of short care labels and also answer a few difficult questions about plant disease. Her developer kept the model from the PHP SDK starter program without thinking about it, and she asks whether that choice suits both jobs and the budget.

```php
$message = $client->messages->create(
    model: Model::CLAUDE_OPUS_5_6,
    maxTokens: 1000,
    messages: [
        ['role' => 'user', 'content' => 'Write a care label for lavender.'],
    ],
);
```

Claude models are not interchangeable: they vary in capability and in cost. Claude Platform's Models overview compares them on exactly those two measures, so it is the place to weigh each job's difficulty against its price. The request names its model in the `model` argument, here `Model::CLAUDE_OPUS_5_6`, and that argument is where the chosen model goes.